**Prefix check failures tied to async tools**

The prefix check for preserved thinking in the Claude Messages API can fail after certain edits to a conversation with async tools. Examples include:

- adding the wait tool entry, or editing it
- editing a result that comes before a response with a thinking block
- after a compaction summary, dropping or editing a call that was still running at that point, or that call's latest result before it

This list isn't exhaustive, and a failure's outcome depends on the model.